**I call `SDKAuth` in my Zoom Windows app and then nothing happens. No success, no error, it just hangs. What's usually behind that?**

The most common cause is a missing Windows message loop, according to the Windows authentication guide in the Zoom plugin, a partner-built Claude plugin in Anthropic's knowledge-work-plugins repository. The app has to process Windows messages while it waits for the SDK's authentication callback, as the guide's examples do with this loop:

```cpp
MSG msg;
while (PeekMessage(&msg, NULL, 0, 0, PM_REMOVE)) {
    TranslateMessage(&msg);
    DispatchMessage(&msg);
}
```

The guide names two other causes of waiting forever with no callback: network or firewall blocking, and a JWT (JSON Web Token) whose format is invalid.